Have a safe place ready before creating a Claude for Government admin API key, because the full value appears a single time, and losing it means making a replacement and revoking the lost key. To make one, select **Usage and cost reports**, **Compliance activity feed**, or both under **This key can read**, give the key a name, and click **Create key**. Copy and store it before clicking **Done**. All of this happens in the organization admin portal under **Settings > Admin API keys**.